**Claude Cowork and Claude for Excel Compared in One Finance Workflow**

Alice Fong, a member of Anthropic's corporate finance and strategy team, wrote in May 2026 that she uses Claude Cowork and Claude for Excel in parallel. The division follows the kind of file in front of her.

| | Claude Cowork | Claude for Excel |
|---|---|---|
| Purpose | Writing and synthesizing information in a document or deck | Editing with Claude directly in the financial model |
| Workflows | Board deck, monthly financial review | Financial model work |
| Cadence | Quarterly and monthly | As needed |

**On the Claude Cowork side.** For the quarterly board deck, Fong asks Claude Cowork to confirm that each number and claim ties back to a single source of truth, then to read as a board member would and flag self-contradictions or context the reader lacks. She reports that it finds things she would have missed and repeats the check whenever the figures move. For the monthly financial review, a Google Doc with a tab per month laid out as a variance analysis against forecast, she pastes in the relevant table from the model, links supporting context and requests a first pass in the team's voice: "revenue was A versus B, off by C%, driven by D." Referencing the prior month's document keeps that voice steady, she says, and she edits the result.

**On the Claude for Excel side.** Fong says the product was once unable to follow references across tabs. By May 2026 it could trace a balance sheet that won't balance through multiple tabs to find the root cause. Before investing time in a model she hasn't seen, she asks Claude to summarize its key drivers and flag structural issues.